Omar leads a web team and notices that Claude Code has no Artifact tool in one repository, though it works in the others. The company administrator insists the central policy allows it and offers to force it on.

Forcing won't work. The `enableArtifact` setting turns the Artifact tool off when it is `false` in any admin source, which means remote settings, an MDM or OS-level policy, or a managed settings file. A `false` in the developer's user, project or local settings turns it off too, and no source turns it back on.

Since only one repository is affected, Omar looks in that project's project and local settings for this entry:

```json
{
  "enableArtifact": false
}
```

The `false` has to be removed where it was set, since a `true` in managed settings doesn't override it. This rule requires Claude Code v2.1.242 or later.